Fifty characters is the ceiling for a trial's short title, and "Version 1.0 Draft" plus the current date is how a newly generated protocol is labeled. The long title carries more: study type (for example "A Randomized, Double-Blind, Placebo-Controlled"), phase, intervention name, indication and population, the last in a form like "in Adults with [Condition]". Drug trials state "Phase 2" or "Phase 3"; device trials can leave the phase out or say "Pivotal". Claude follows these rules for the Synopsis table under Anthropic's clinical-trial-protocol skill in the anthropics/healthcare repository.